An IT services owner once bought a huge scraped spreadsheet of companies and never called any of them. Now he asks Claude for new prospects and wonders whether he should expect hundreds of names again.

The grow-pipeline skill in Anthropic's small-business plugin tells Claude not to pad the prospect list. Its reasoning is that forty researched rows the owner will actually call beat five hundred scraped ones the owner bounces off.

In practice, the list step, run by the `lead-finder` skill, produces 40 to 60 ranked companies. Each row has a named person, a reason to call, and a score for fit, signal and reachability. The ideal customer profile behind the list is derived from the customers who actually pay, using QuickBooks, HubSpot or an uploaded CSV.